**Debugging a usage report: `cache_creation.ephemeral_5m_input_tokens` is nonzero on requests with web search, though our code only asks for 1-hour caching. Bug in our code?**

Likely not. Those tokens come from a breakpoint that the Claude API adds itself. When a request has prompt caching enabled and Claude uses a server tool (web search, web fetch or code execution, for example), the API automatically puts a cache breakpoint on the server tool result.

That breakpoint always has the default 5-minute TTL (time to live), whatever TTL your own `cache_control` markers use. Its writes are reported in the response `usage` under `cache_creation.ephemeral_5m_input_tokens`, so 5-minute writes can appear even when all your markers are set to 1 hour.